A 400 error on Claude Haiku 5.5 can come from a thinking budget carried over from Claude Haiku 4.5 code. This Messages API request works on the older model:

```json
{
  "model": "claude-haiku-4-5",
  "max_tokens": 16000,
  "thinking": { "type": "enabled", "budget_tokens": 8000 },
  "messages": [{ "role": "user", "content": "..." }]
}
```

With `model` changed to `claude-haiku-5-5`, that `thinking` value is rejected. The working version sets `"thinking": {"type": "adaptive"}` and adds `"output_config": {"effort": "medium"}`, so the amount of thinking is governed by an effort level. This mode is called adaptive thinking.